A management consultant is preparing a talk for executives from several sectors. He needs concrete examples of how old software holds businesses back, because the abstract argument has not persuaded earlier audiences.

Anthropic's Code Modernization Playbook gives three industry effects of technical debt. Financial services organizations struggle to implement real-time fraud detection on batch-processing systems. Healthcare providers cannot meet interoperability mandates with siloed databases. Retailers face customer data protection requirements that legacy architectures were never designed to support.

Each of the playbook's examples pairs a present-day demand with the older design that blocks it: real-time detection with batch processing, interoperability with data silos, and data protection with architectures built without it in mind. The consultant can give one slide to each industry and credit the examples to Anthropic's guide.